`created_at.gte`, `activity_types[]` and `page` illustrate how the Claude Platform Compliance API names its query parameters. The first is a range filter, written in dot notation. The second is an array filter, marked by a `[]` suffix. The third is a pagination parameter; depending on the endpoint, pagination uses `after_id`, `before_id`, or `page`. The Safety Cases API is the exception for range filters, which it writes with brackets, as in `updated_at[gte]`.